An orchestra's librarian has asked for an agent that finds parts in the private sheet-music catalog. The developer has an active link into the network and wants to attach it by clicking through a browser.

Claude Managed Agents can use an MCP tunnel on Claude Platform (research preview), which connects a workspace to private Model Context Protocol (MCP) servers, straight from the Claude Console:

1. Open `platform.claude.com/sessions`, create a session and select **Create new agent**, which makes the MCP server list editable.
2. Under **MCP servers**, click **MCP server**, open the dropdown and select the tunnel.
3. Enter the **Subdomain** that the proxy routes to the catalog server and the **Path** that this server expects.

The **Resolves to** line then displays the exact URL, so the developer can compare it with the intended address. Any OAuth or bearer token the catalog requires is supplied separately from the tunnel.